**The last line of the GitHub Action's scan skill**

Dmitri, a technical writer, is listing every file that an unattended security scan refers to, so that his internal guide is complete. He has noted the linked recipes and specifications. At the very bottom of the instructions he finds one more line, which starts with an at sign and has no label.

He is reading the `ci-review` skill of the Claude Security plugin, described as "The scan that the plugin's GitHub Action runs." Its final line is:

```
@${CLAUDE_PLUGIN_ROOT}/skills/claude-security/role.md
```

This is an @-reference to `role.md`, a file that belongs to the plugin's `claude-security` skill, which is why the path runs through `skills/claude-security/` although the line appears in `ci-review`. It follows the four named paths, SCRIPTS, REPORT SPEC, PATCH SPEC and PATCH REVIEW BRIEF, which are written as labelled Markdown links. Dmitri adds `role.md` to his list as the file referenced at the close of the skill.